To see whether a condo association's monthly maintenance-summary job works, its developer is tempted to change the schedule to fire in five minutes and change it back afterward.

Claude Managed Agents makes that edit unnecessary. A deployment, the resource that runs an agent on a schedule, can be triggered by hand:

```
POST /v1/deployments/{id}/run
```

The manual run gives a result now instead of at the first firing, and it doubles as the deployment's smoke test.

Finding the output takes a small fetch helper. It reads the latest `deployment_runs` entry, takes its `session_id`, prints the Console URL for that session and lists the artifacts. In Python the listing call is `files.list(scope_id=session_id)`. Because deployments are newer than the rest of Managed Agents, the developer confirms `hasattr(client.beta, "deployments")` before writing `client.beta.deployment_runs` calls.